**A colleague told me Anthropic's Claude Enterprise admin webinar is only about logins and user access, with nothing on models or data. Is that true?**

No, your colleague is mistaken. "Configuring Claude: Guidance for Enterprise Admins" does teach identity and access, but choosing your org defaults is a topic of its own. That part covers the default model and model access, data retention, and the settings that matter most for solid governance. Anthropic also lists model defaults and data settings among the settings that matter most when a Claude Enterprise org is first set up. An admin with questions about these defaults can raise them in the webinar's dedicated live Q&A time.